**The `Param` forms of enabled and disabled in Claude API Compliance Settings**

For the enabled and disabled states of Compliance Settings, the Claude API defines a pair of objects whose names end in `Param`. Each one carries a `type` field holding the state as a string.

```
ComplianceSettingsStateEnabledParam object
  type: "enabled"

ComplianceSettingsStateDisabledParam object
  type: "disabled"
```

A value that is either of these two objects belongs to the type called `ComplianceSettingsStateParam`.